**Do you lose any options by going fully asynchronous in Java?**

No. In the Anthropic Java SDK the asynchronous client accepts the same options as the synchronous one, and what changes is the return type, since most methods hand back `CompletableFuture`s. A message request, for example, yields a `CompletableFuture<Message>`. For code that never needs the synchronous form, declare the client as `AnthropicClientAsync` and build it with `AnthropicOkHttpClientAsync`:

```java
AnthropicClientAsync client = AnthropicOkHttpClientAsync.fromEnv();

MessageCreateParams params = MessageCreateParams.builder()
    .maxTokens(1024L)
    .addUserMessage("Hello, Claude")
    .model(Model.CLAUDE_OPUS_5_6)
    .build();

CompletableFuture<Message> message = client.messages().create(params);
```